`session.agent.model.inference_geo` shows the inference geography that a Claude Managed Agents session (beta) is pinned to. A session snapshots its agent's config at creation, so reading this value confirms where the session's turns are bound, whatever the workspace default is today. In the Python SDK (`anthropic>=0.121.0`), with existing agent and environment ids:

```python
import anthropic

client = anthropic.Anthropic()
session = client.beta.sessions.create(
    agent=agent_id,
    environment_id=env_id,
    betas=["managed-agents-2026-04-01"],
)
print("session pin:", session.agent.model.inference_geo)
```